# Decision guide: changing how Claude Code looks in a terminal

Several different controls affect the appearance of a Claude Code session. Start from what you want to change.

**You want Claude Code's colors to suit your terminal.** Run `/theme`, or open `/config` and use the theme picker there. Either route selects a Claude Code theme, meaning the set of colors Claude Code uses for its own interface.

**You want the terminal's own color scheme to change.** Claude Code is the wrong place to look. The terminal application sets its color scheme, and Claude Code has no control over it.

**Your system switches between light and dark appearance.** Pick the auto option in the theme picker. It detects whether the terminal's background is light or dark. The Claude Code theme therefore tracks OS appearance changes whenever your terminal does, so the result depends on the terminal following the OS.

**None of the built-in presets appeal to you.** Look further down the `/theme` list. Besides the presets, it shows every custom theme you have defined and any themes that your installed plugins contribute.

**You want different information at the bottom of the interface.** That is a job for a custom status line, which is configured apart from the theme. A status line can display the current model, the working directory, the git branch, or other context.

| Goal | Where to go |
| :- | :- |
| Match Claude Code to the terminal | `/theme` or `/config` |
| Follow light and dark changes | Auto option in the picker |
| Recolor the terminal itself | The terminal application |
| Show model, directory or branch | Custom status line |